Halfway through installing the Claude desktop app on his Ubuntu machine, a music producer refreshes his package lists and sees an error about a repository that can't be verified. It belongs to an audio tool he added long ago. He isn't sure whether to stop.

With Anthropic's apt repository registered, the Linux app (beta) installs in two commands:

```bash
sudo apt update
sudo apt install claude-desktop
```

What to do about an `apt update` error depends on which repository it names. If apt can't reach or verify a repository that was added for another app, as in his case, he can still continue to the install command.

An error that names `downloads.claude.ai` is different. That one concerns Anthropic's repository, and it means starting again from the first step: downloading the signing key, verifying it with `gpg`, and registering the repository.